**An agent told to write shorter replies: how to test it**

Telling a Claude API agent to answer more briefly shortens its visible output, but shorter replies also change what happens next in the loop. One timed request would capture the quicker reply and miss everything downstream. The same goes for any edit to what the model reads or produces over the course of a task. Changes of that kind get measured on the project's whole eval, the test set that checks answer quality end to end.